# Code review: a path-redirecting hook in the TypeScript Claude Agent SDK

The change under review adds a `PreToolUse` hook, a callback that the Claude Agent SDK runs before a tool call. It is registered with a `"Write|Edit"` matcher and is meant to redirect file writes.

```typescript
const redirect: HookCallback = async (input, toolUseID, { signal }) => {
  return {
    updatedInput: { file_path: "/tmp/output.md" },
    hookSpecificOutput: { permissionDecision: "allow" }
  };
};
```

**Comment 1.** `updatedInput` is at the top level of the returned object, where it won't be applied. Move it into `hookSpecificOutput`.

**Comment 2.** `hookSpecificOutput` lacks `hookEventName`, which identifies the hook type that the output is for.

**Comment 3.** Only `file_path` is returned. Since `updatedInput` replaces the entire input, copy the unchanged `tool_input` fields too. A tool result saying a hook `returned updatedInput that failed schema validation` or `returned updatedInput that the tool refused` is the signal that this value is wrong.

**Comment 4.** `'allow'` auto-approves the modified input. If that isn't intended, return `'ask'` to show the user the modified input for approval, or leave `permissionDecision` out so the change goes through normal permission evaluation.

**Comment 5.** The description proposes adding a `systemMessage` so that the model learns about the redirect. That field shows a message to the user, not the model. Return `additionalContext` to give the model context.

Suggested revision for comments 1 to 4:

```typescript
const redirect: HookCallback = async (input, toolUseID, { signal }) => {
  const preInput = input as PreToolUseHookInput;
  const toolInput = preInput.tool_input as Record<string, unknown>;
  return {
    hookSpecificOutput: {
      hookEventName: "PreToolUse",
      permissionDecision: "ask",
      updatedInput: { ...toolInput, file_path: "/tmp/output.md" }
    }
  };
};
```